**Drawing at logical pixels on a HiDPI canvas for a Zoom app**

A Zoom app can keep its drawing code in logical pixels, for example a 1280 by 720 layout, while the canvas itself is enlarged by the display's pixel ratio. The ratio comes from `window.devicePixelRatio`, or 1 if that is missing, and `ctx.scale` applies it to the context. Afterwards the full enlarged canvas is read with `getImageData()`. The partner-built Zoom plugin's Layers API reference (Anthropic's knowledge-work-plugins repository) uses this approach to prepare HiDPI input for `drawImage()`.

```javascript
const dpr = window.devicePixelRatio || 1;
canvas.width = 1280 * dpr;
canvas.height = 720 * dpr;
const ctx = canvas.getContext('2d');
ctx.scale(dpr, dpr);
// ... draw at logical pixels ...
const imageData = ctx.getImageData(0, 0, canvas.width, canvas.height);
await zoomSdk.drawImage({ imageData, x: 0, y: 0, zIndex: 0 });
```